# Tracing two values through a Claude Enterprise MCP tunnel on Docker Compose

An Owner who creates an MCP tunnel in claude.ai hands the engineer a tunnel ID and a domain. Following those two values through the reference deployment files shows how the stack fits together.

**First stop: `.env`.** The values are stored as `TUNNEL_ID=tnl_01...` and `TUNNEL_DOMAIN=abc123.tunnel.anthropic.com`. If the same tunnel is installed again somewhere else, that install gets the identical ID and domain.

**Second stop: `setup`.** This service sits in `profiles: ["setup"]`, uses the `tunnel-gateway` image, and replaces the entrypoint with `["/setup"]`. It is the one service that receives both values:

```yaml
command:
  - init
  - --api-url=https://api.anthropic.com
  - --output=dir:/data
  - --transport=relay
  - --tunnel-id=${TUNNEL_ID:?}
  - --tunnel-domain=${TUNNEL_DOMAIN:?}
  - --skip-token
  - --register-ca
```

**Third stop: `mcp-proxy`.** The proxy gets the domain as a flag beside its config path: `["-config=/etc/mcp-gateway/config.yaml", "-tunnel-domain=${TUNNEL_DOMAIN:?}"]`.

**Fourth stop: `tunnel-client`.** The client runs `["connect", "--config=/etc/tunnel-client/config.yaml"]` and receives the ID as an environment variable, `TUNNEL_ID: ${TUNNEL_ID:?}`. The proxy and the client are the long-running services, and each has `restart: unless-stopped`.

At each stop, `docker-compose.yaml` refers to the value as `${VAR:?}`. The image lines follow the same pattern: `image: ${PROXY_IMAGE:?}` and `image: ${TUNNEL_CLIENT_IMAGE:?}`.

A typo in `TUNNEL_DOMAIN` therefore travels into both `setup` and `mcp-proxy`, and the setup component has no way to notice that the domain is wrong. Have an Owner check the ID and the domain in `.env` against the tunnel's page. On a Helm install, the file to check is `values.yaml`.